**Rewind to your last message**

The safe restart point after unreliable structured output is the most recent message from your side, with Claude's faulty response left out. Two events on a Claude API message thread (beta) call for this rewind: output that doesn't match your schema, and a stream that drops while a strict tool or a JSON output format is in use. In both, skip the response's tool calls and send no continue request. The tool for the restart is a create request, which begins a new thread:

```json
"thread": {"type": "create"}
```